An engineering manager wants only two colleagues to be able to green-light builds in her copy of Anthropic's Long-Horizon Coding Agent Demo, and she is filling in the rest of its non-secret settings at the same time. These live under Settings > Secrets and variables > Actions > Variables. Approval rights come from `AUTHORIZED_APPROVERS`, a comma-separated list of GitHub usernames. `AWS_REGION` names the region where the infrastructure is deployed, for example `us-east-1`. `AGENTCORE_AGENT_ID` is the AgentCore runtime ID printed by `make create-runtime`, and `APP_CDK_STACK_NAME` is the CDK stack name for the agent-generated app, such as `canopy-app-stack`. Three more values are outputs of the CDK deploy: `PREVIEWS_BUCKET_NAME` (the S3 bucket for previews), `PREVIEWS_CDN_DOMAIN` (their CloudFront domain) and `PREVIEWS_DISTRIBUTION_ID`, the CloudFront distribution ID used for cache invalidation.